# Glossary: the parts of an Agent Skill's header

**Agent Skill.** Instructions, plus any additional files, that Claude can discover and use for a task. The central file is `SKILL.md`.

**Frontmatter.** The YAML block in `SKILL.md`. Two fields are required, `name` and `description`.

```yaml
---
name: analyzing-spreadsheets
description: Analyzes spreadsheet data and summarizes it. Use when the user asks for analysis of a spreadsheet.
---
```

**`name`.** The Skill's identifier, 64 characters at most. The allowed characters are lowercase letters, numbers and hyphens, so `Analyzing_Spreadsheets` breaks the rule through both its capitals and its underscore. XML tags are not allowed.

**Reserved words.** `anthropic` and `claude`. A `name` cannot contain either of them, which rules out `claude-spreadsheets` even though every character in it is permitted.

**`description`.** A non-empty text of up to 1,024 characters, also free of XML tags. It should answer two questions: what does this Skill do, and when should it be used? In the example, the first sentence handles the former and the second sentence the latter.

**Metadata.** The name and description together. This is the only part of each Skill that is pre-loaded at startup, and that happens for all Skills.

**On-demand content.** Everything else. Claude reads `SKILL.md` when the Skill becomes relevant, and it reads additional files only as the need arises. For this reason, not every token in a Skill has an immediate cost.